**Q: Tiny labels are unreadable in the full screenshots I send back from Claude's browser use tool. Can Claude look closer at part of the page?**

Yes, with `zoom`. The `browser_toolset_20260801` toolset on the Claude API has two capture members, and your application runs both. `screenshot` takes only an optional `tab_id`, captures the viewport, and returns an `image` block. `zoom` adds a `region` input, written as `[x0, y0, x1, y1]` in viewport pixels, and also accepts an optional `tab_id`. Your code crops that rectangle, upscales it, and sends it back as an `image`, which lets Claude inspect small text or controls. An example `zoom` input:

```json
{ "region": [100, 200, 400, 320] }
```

These two are the only members whose results require an `image` block.